**Q: How did Harvey check whether Claude Opus 4.6 could handle legal work? Did actual lawyers look at it?**

They did. During early access to Claude Opus 4.6, before its public launch, Harvey's research team brought in experienced lawyers to test the model on legal tasks. In parallel, the team ran it through BigLaw Bench, Harvey's benchmark for real-world legal work. Anthropic's February 9, 2026 article reports that one of Harvey's internal lawyers ran a single query and said the output felt "smart and analytical, like it's actually thinking." Anthropic called it a strong signal when structured evaluations and subject matter experts say the same thing.